# Decision Guide: Which URL and Credentials for List Session Thread Events?

List Session Thread Events is the beta Managed Agents operation that fetches one thread's events from a session. Its route is `GET /v1/sessions/{session_id}/threads/{thread_id}/events`, but the host and the authentication depend on where you reach Claude. Choose the command that matches your platform.

**If you call the Claude API directly with an API key,** the host is `api.anthropic.com` and the key is a bearer token:

```bash
curl https://api.anthropic.com/v1/sessions/$SESSION_ID/threads/$THREAD_ID/events \
    -H 'anthropic-version: 2026-10-21' \
    -H 'anthropic-beta: managed-agents-2026-04-01' \
    -H "Authorization: Bearer $ANTHROPIC_API_KEY"
```

**If you use Claude Platform on AWS,** the region is part of the host name, curl signs the request with AWS credentials, and the workspace is named in a header:

```bash
curl https://aws-external-anthropic.$AWS_REGION.api.aws/v1/sessions/$SESSION_ID/threads/$THREAD_ID/events \
    -H 'anthropic-version: 2026-10-21' \
    -H 'anthropic-beta: managed-agents-2026-04-01' \
    --aws-sigv4 "aws:amz:$AWS_REGION:aws-external-anthropic" \
    --user "$AWS_ACCESS_KEY_ID:$AWS_SECRET_ACCESS_KEY" \
    -H "x-amz-security-token: $AWS_SESSION_TOKEN" \
    -H "anthropic-workspace-id: $ANTHROPIC_AWS_WORKSPACE_ID"
```

**If you use Google Cloud (Anthropic managed),** the project and workspace move into the URL, and the bearer token comes from `gcloud`:

```bash
curl https://claude.googleapis.com/v1/projects/$ANTHROPIC_GOOGLE_CLOUD_PROJECT/locations/global/workspaces/$ANTHROPIC_GOOGLE_CLOUD_WORKSPACE_ID/invoke/v1/sessions/$SESSION_ID/threads/$THREAD_ID/events \
    -H 'anthropic-version: 2026-10-21' \
    -H 'anthropic-beta: managed-agents-2026-04-01' \
    -H "Authorization: Bearer $(gcloud auth application-default print-access-token)"
```

All three commands end in the same session and thread path and carry identical version and beta headers. When moving a script between platforms, three things change: the part of the URL before `/v1/sessions`, the way the request is authenticated, and where the workspace ID goes. The direct Claude API command names no workspace, the AWS command uses the `anthropic-workspace-id` header, and the Google Cloud command uses a path segment.